**`timed_stream()`: timing a streamed Claude API request**

`timed_stream()` is the Python helper in the Claude Cookbook notebook "Latency Optimization on the Claude API" (published November 2, 2026). It loops over a stream's events and, on `content_block_delta` events, stores the first moment a `text` delta or a non-empty `thinking` delta appears. `stream.get_final_message()` then returns the complete message, and the end time is time to last token (TTLT). Below, `client` is an Anthropic Python SDK client and `request` holds the request parameters.

```python
marks = {}
start = time.perf_counter()
with client.messages.stream(**request) as stream:
    for event in stream:
        if event.type == "content_block_delta":
            kind = event.delta.type.removesuffix("_delta")
            if kind == "text" or (kind == "thinking" and event.delta.thinking):
                marks.setdefault(kind, time.perf_counter() - start)
    message = stream.get_final_message()
marks["done"] = time.perf_counter() - start
```